**Q: Surely Canva throws an error if I pass a URL or file path into an autofill image field?**

It doesn't, according to the gotchas file for the social-content-engine skill in Anthropic's small-business plugin. When an autofill image field receives an empty string, a file path, a URL, or a stale or invalid `asset_id`, Canva returns no error. It silently renders the template's default placeholder graphic, such as a generic landscape with clouds and hills. The design looks "finished," but the hero image is stock art instead of the owner's product photo.

The file's remedy is to upload via `POST /v1/asset-uploads`, poll `GET /v1/asset-uploads/{job_id}` until `status == "success"`, and pass the returned `asset.id`, not the `job_id`, into the image field.